A law school clinic student who needs to confirm an appointment with a client, ask a client for documents, or send a short "we filed it" note is writing routine correspondence. In Anthropic's claude-for-legal GitHub repository, the legal-clinic plugin no longer handles these letters through `plain-language-letters`, which is deprecated. They now go through the skill stored in `skills/client-letter/`, which is run as `/client-letter [type]`.